**What a client secret helper script must do**

A client secret helper script supplies the OAuth client secret for a Claude Desktop managed MCP server from the device. It must write exactly one JSON object to stdout, in this shape:

```json
{"clientSecret": "…"}
```

It must also exit with code `0` within 30 seconds. Claude Desktop runs the script each time the server connects or refreshes its sign-in in the background.